A frontend developer at a small budgeting startup has cloned the finance assistant quickstart in `anthropics/claude-quickstarts` and is searching its files for the code that converts the hosted agent's activity into something the chat can display. She cannot find it.

The code is missing from the repository because it lives in a dependency. In `managed-agents/copilot-kit-ag-ui`, the translation between Claude Managed Agents (agents that Anthropic runs, with server-side sessions and an event stream) and AG-UI is done by an upstream npm package, `@ag-ui/claude-managed-agents`. To study that translation, she should look at the package, which is listed at https://www.npmjs.com/package/@ag-ui/claude-managed-agents. For the demo's own code, the project's `CLAUDE.md` holds an architecture diagram, a map of where the interesting code is, and design notes.